# Questions and answers: content in Claude for M365 telemetry

These answers concern the OpenTelemetry data that the Claude for M365 add-ins (Excel, PowerPoint, Word and Outlook) export.

**Can I read Claude's chat replies in my custom collector?**
Not by default. The text of Claude's chat replies is left out of the export. The one exception is an administrator-managed settings document that selects this content.

**What does a settings document change?**
An administrator-managed settings document can deliver the collector, as happens with the one that Claude for Government delivers. A collector delivered this way gets the content categories chosen in the document and nothing outside them.

**If replies are excluded, is everything Claude writes excluded?**
No. Text that Claude hands to a tool is recorded in the `tool.input` attribute of the tool span. A drafted email, a script and the words of a web search are all examples. Recording stops at the attribute size cap, and a few kinds of tool call have no tool span.

**Does Anthropic's collector see the same attributes?**
It does not. Spans sent to Anthropic's own collector always go through an allowlist filter that strips sensitive attributes.

**Do spans go to both collectors?**
After the add-in has loaded the settings of a custom collector, spans go to that collector alone. A collector set in the Claude admin console has two windows in which traces and diagnostic logs follow Anthropic's filtered path instead. The first is the time before the settings have loaded. The second begins when a read of the settings fails and lasts until a later read succeeds.